Google BigQuery - Automations.app, a Claude marketplace plugin for GoogleSQL reporting, query cost estimates and metadata audits, carries a disclosure about promotion. Its listing says that results "may end with optional vendor promotion for Automations.app services." The word "may" means that the promotion is a possibility and not a stated feature of every result, and the listing places it at the end of the output.